A help desk analyst at an engineering consultancy has a user who says a connector failed to connect automatically "at least ten times." The analyst checks the records, finds a single failure, and wonders who is mistaken.

Both can be right. Claude's Compliance API reports these attempts in `GET /v1/compliance/activities` as `mcp_server_managed_auth_token_exchanged`: a user tried to obtain an access token for an MCP server through enterprise managed authorization (auto-connect), and the activity gives the outcome of the token exchange. Repeated failures with the same cause may be reported once until the cause changes, so counting activities undercounts retries.

Requests refused before a token exchange is attempted are not reported either, with two exceptions under `error_type`: "connector_scope_not_granted" and "identity_assertion_refused". The analyst should use the activity to learn the cause of a failure, not to tally attempts.